`api.anthropic.com` does not belong on the host list for `gateway` mode, the `egress.mode` value that limits self-hosted Claude Managed Agents sandboxes on Kubernetes to your servers, the dispatcher and the hosts you name. The sandboxes have no need for it. Listing it would let code that carries its own Developer API key send data out that way. The same caution covers every entry that accepts uploads, a Git host for example, so keep the list to the hosts that commands require.